Output in hand, the builder of a survey-analysis helper isn't sure how to give Claude the file names it asked for. The Claude API is stateless, so the follow-up request for the bash tool resends the conversation and extends it. In the Python SDK:

```python
response = client.messages.create(
    model="claude-opus-5-6",
    max_tokens=1024,
    tools=[{"type": "bash_20250124", "name": "bash"}],
    messages=[
        {"role": "user", "content": "List all Python files in the current directory."},
        {"role": "assistant", "content": [{
            "type": "tool_use",
            "id": "toolu_01A09q90qw90lq917835lq9",
            "name": "bash",
            "input": {"command": "ls *.py"},
        }]},
        {"role": "user", "content": [{
            "type": "tool_result",
            "tool_use_id": "toolu_01A09q90qw90lq917835lq9",
            "content": "analysis.py\nprocess_data.py\n",
        }]},
    ],
)
```

Three messages appear in order: the original request, the assistant's `tool_use` block naming the command, and a `user` message with the `tool_result`. Its `tool_use_id` repeats the block's `id`, its `content` is the command's output, and the `tools` list stays in the request.